A game studio reruns tests on the instruction packages behind its Claude-based production assistant. The maintainer now has a sheet of slipping scores and argues with colleagues about what to do with each one.

The packages are Agent Skills, and evaluation results signal which action to take:

| Result | Action |
| --- | --- |
| Declining trigger accuracy | Update the Skill's description or instructions |
| Coexistence conflicts | Consolidate overlapping Skills or narrow descriptions |
| Consistently low output quality | Rewrite instructions or add validation steps |
| Persistent failures across updates | Deprecate the Skill |

Trigger accuracy means activating on the right queries only, and coexistence means not degrading other Skills. So a patch-notes Skill that activates at the wrong times gets an updated description or instructions. Two bug-triage Skills competing for the same requests are merged or narrowed, and a localization Skill that keeps failing after several updates is deprecated.